**Q: My validator rejects any MCP response that lacks an `id`, because I believed responses always carry one. It just rejected an error response. Is the peer broken?**

Not on that evidence, because your validator is stricter than the schema. In the Model Context Protocol (MCP) 2026-07-28 schema, a `JSONRPCErrorResponse`, the response indicating that an error occurred, has an optional `id`:

```ts
interface JSONRPCErrorResponse {
  jsonrpc: "2.0";
  id?: RequestId;
  error: Error;
}
```

Only `jsonrpc: "2.0"` and `error` (an `Error`) are required here. The rule you implemented does hold for the success type, `JSONRPCResultResponse`, where `id` (a `RequestId`) is required. Keep the check for result responses, and accept error responses with or without an `id`.